**`cmek_not_ruled_out`**

`cmek_not_ruled_out` is a Claude API beta error code that comes with HTTP status 400. It means that the request is not supported for an organization that may use customer-managed encryption keys (CMEK). The word "may" is part of the condition. The error's `details` object is `BetaCMEKNotRuledOutErrorDetails`:

```
error_code: "cmek_not_ruled_out"
details: BetaCMEKNotRuledOutErrorDetails
  error_code: "cmek_not_ruled_out"
```